**Planning a cluster where agents receive and return files**

Two things need attention before agents on a Kubernetes deployment of self-hosted Claude Managed Agents can receive attached files and hand back outputs. Capacity is one: limits for every sandbox pod grow by 128 MiB of memory and 0.5 CPU. Image freshness is the other: any sandbox image, custom or not, that predates the scripts and `ant` version in the release's archive stops new pods from running sessions. Both follow from turning on the extra file-copying container, which serves the preview Files API.